A developer at a manufacturing firm is building a report of who did what, and wants it to separate changes made by people from changes made by a system. The input is Security posture activities from Anthropic's Compliance API, mapped to Open Cybersecurity Schema Framework (OCSF) 1.6.0 events.

Each activity's `actor` object needs two general steps. First, add `host` to `metadata.profiles`. An OCSF profile is an optional attribute set, and `host` is the profile that carries `actor`. Second, copy `actor.type` unchanged to `unmapped.actor.type`.

```json
{
  "metadata": { "profiles": ["host"] },
  "unmapped": { "actor": { "type": "user_actor" } }
}
```

This excerpt shows only those two parts of an event. The report can then read `unmapped.actor.type` to tell a `user_actor` from a `system_actor`, since the original value survives the conversion exactly as it appeared in the activity.